**Q: How do I take the logo off an Active Linked billing app in the Claude Console? Is it the usual Save changes button?**

The logo has its own flow. Open the app's **Appearance** tab and remove the logo, or upload a new one if you're replacing it. A dialog box opens, and you click **Send to review** there. If you cancel instead, the logo doesn't change.

Consider the timing first. On a live Linked billing app (part of the Claude Platform OAuth beta), a logo change limits new connections to test users until Anthropic approves it, and customers see the change once it's saved. For organizations with invoiced billing, no change starts a review.